Viewing and managing the webinars of a Zoom sub account's users has a dedicated classic OAuth scope. It covers creating, fetching, listing, updating and deleting webinars and changing their status. Fetching a webinar's token, creating and listing templates, creating invite links, reading tracking sources and listing past instances come with it too. The Zoom plugin in anthropics/knowledge-work-plugins records the description "View and manage sub account's user webinars" for this scope, named `webinar:master`.